**`ant beta:sessions connect`**

`ant beta:sessions connect` is the `ant` CLI command for chatting with a Claude Managed Agents session, and it needs an interactive terminal. Where none is available, two other commands cover the exchange on a self-hosted server: `ant beta:sessions:events send` sends the message, and `ant beta:sessions:events list` reads the reply.